A freelancer finishes her contract on a real-estate listings site. The engineering lead removes her home address range from the Claude Enterprise organization's permitted networks and expects her nightly automation to end. It starts again the next night.

Blocking a user with the Claude Enterprise IP allowlist, a beta feature that limits covered apps to listed IP ranges, doesn't halt that user's cloud scheduled tasks. These tasks, found in Cowork, the unified Claude experience, and Claude Code, keep starting runs with no time limit.

Two actions stop new runs for a single user. The first is to remove the user from the organization. The second is to take away any custom roles that give the user the scheduled tasks permission. Since the freelancer's work is done, removal suits this case; taking away the roles suits someone who should remain a member.